**The customer clearly shows as Linked, and we authenticate as our app's service account. We did switch off operator-only authentication recently. Is that related to our `403 user_profile_not_billable` errors?**

Yes. With operator-only authentication turned off in Claude Platform linked billing (beta), your OAuth app's service account can no longer bill a customer's Claude organization on its own. Only that customer's access token can, whatever the **Linked** label says.

If you hold their access token, send the request with it, and refresh the OAuth tokens beforehand if it has expired. If you have no refresh token, or the refresh comes back with `invalid_grant`, link the customer again. Of this error's four causes, this is the only one that relinking the same organization can fix.